# Decision guide: which machines should use the Claude apps gateway?

The Claude apps gateway, a self-hosted service between Claude Code and your model provider, signs people in with a browser device flow. The CLI polls while a developer approves the sign-in in a browser. That design settles how each kind of machine is set up.

| Machine or workload | Choice |
| :- | :- |
| Developer laptop | Gateway, with `forceLoginMethod` and `forceLoginGatewayUrl` deployed |
| Remote development box with no display | Gateway, through `/login` over SSH |
| Scripts run by a signed-in developer | Gateway session already stored |
| Claude Desktop | Gateway, through `bootstrapUrl` |
| CI runner | The provider, directly |

**CI runners.** Gateway sign-in needs a developer's approval, so configure jobs against the provider. Keep `forceLoginMethod` and `forceLoginGatewayUrl` off runners: where managed settings set them, a session authenticating with `ANTHROPIC_API_KEY`, `ANTHROPIC_AUTH_TOKEN` or `apiKeyHelper` exits at startup.

**Headless development boxes.** The approving browser need not be on the machine that polls. The developer connects over SSH, runs `/login` there, and opens the verification link in a laptop browser.

**Scripts and agents.** Once a developer is signed in, later sessions that read the same stored credentials use the gateway session, and Claude Code applies the gateway policy to each. This includes `claude -p` runs and Agent SDK sessions. Each operating system account and `CLAUDE_CONFIG_DIR` directory keeps its own credentials.

**Claude Desktop.** Set `bootstrapUrl` in its managed configuration to `<listen.public_url>/user/bootstrap` and add a `desktop` key to the user's policy. The gateway server needs Claude Code v2.1.203 or later. All enabled tabs then send their model requests through the gateway.